When it is unclear whether the `ant` CLI is using the login a developer just completed, one possible cause of doubt is the shell environment. Credentials for the Claude API can come from several sources, and an environment variable is able to override the session created by `ant auth login`. To find out if that is happening, run the command below, which warns about an overriding variable:

```bash
ant auth status
```